**Q: My scheduled Claude digest fired right on time this morning. Safe to call it done and roll it out to the team?**

Running on time isn't enough; look at what it produced. A scheduled task, a saved prompt Claude runs automatically, has the same access as any other task, so its output lands in your real tools. Review the first run as you would a new hire's first report. For a pipeline digest, open the channel and confirm three things: the digest was posted, it covers yesterday's changes, and it reads the way your team expects. A task that is punctual but posts the wrong summary is one the team will quietly stop trusting.